**The practice guide in Claude Academy's case example**

The practice guide that Claude writes in Claude Academy's case interview example has two lists. Key questions to answer include what is driving the current profitability issue, which business segment offers the best growth opportunity, what the risks are and how to mitigate them, and what success looks like in 12 months. Analyses to complete are a profitability breakdown by product line, customer segment economics (customer acquisition cost, CAC, versus lifetime value, LTV, by segment), competitive positioning, and growth scenario modeling.